A site reliability engineer named Tomás has the Claude apps gateway, the service that his company's Claude Code users sign in to, starting up in a Kubernetes cluster. Two questions remain on his checklist: where HTTPS should end, and which paths the cluster should call to check on the pods.

On Kubernetes, TLS for the Claude apps gateway terminates at the Ingress. Tomás then sets `listen.public_url` in `gateway.yaml`, the file that the gateway reads at boot, to the Ingress hostname. That hostname must not resolve to a public IP address, unless the gateway and the users' machines share a block listed in the `gatewayInternalNetworks` managed setting, because Claude Code otherwise refuses the gateway at sign-in.

The two probes use different endpoints. The readiness probe points at `GET /readyz`, and the liveness probe points at `GET /healthz`.